A market analyst plans to have an AI agent visit supplier websites and copy down prices. A colleague asks what happens if one page contains text telling the agent to do something else.

This risk is called prompt injection: instructions placed in content steer the model away from what the user asked. The README of the Anthropic Computer Use Demo (anthropics/claude-quickstarts) warns about it for Claude in general, without singling out a model version: "In some circumstances, Claude will follow commands found in content even if it conflicts with the user's instructions." It says instructions on webpages or contained in images may override user instructions or cause mistakes. The README suggests taking precautions to isolate Claude from sensitive data and actions, so the analyst would keep both out of reach of the desktop used for browsing.